Every night a build pipeline runs Claude Code with no person at the keyboard. Jonas, the DevOps engineer who owns it, is told the company is moving from Claude Console to Claude Enterprise and wonders who is supposed to sign the pipeline in.

Nobody does: pipelines and scripts don't use Claude Code's `/login`. Jonas has two options.

The first is to keep a Console org and its API keys for automation and migrate only the interactive developer seats.

The second is to switch CI to an Enterprise credential. While signed in to the Enterprise organization, he runs:

```
claude setup-token
```

He then sets the printed token as `CLAUDE_CODE_OAUTH_TOKEN` in the CI environment.

Whichever he picks, the existing CI credentials should not be removed until that option is in place.